Two AWS offerings and two Google Cloud offerings are easy to mix up when you set up Anthropic's Rust SDK (beta), because each has its own Cargo feature, the option that adds its client to the `anthropic` crate. Amazon Bedrock needs `bedrock`, while Claude Platform on AWS needs `aws`. Claude Models on Google Cloud (Anthropic managed) calls for `google-cloud`, whereas Claude Models on Google Cloud (Google managed) calls for `vertex`. The remaining platform, Microsoft Foundry, goes with `foundry`. For Claude Platform on AWS, run:

```bash
cargo add anthropic --features aws
```